**Decision record: where to run agents whose traces will feed our evals**

*Status.* Accepted.

*Need.* We want to build evals from real agent traffic, using OpenTelemetry traces. OpenTelemetry is a vendor-neutral standard in which a trace records one request and a span records one step of it. Our agents will use Claude Managed Agents, the API that runs agent sessions. The company has accounts with both AWS and Google Cloud, so either cloud is acceptable.

*Constraint.* OpenTelemetry support exists for two APIs, and they are not equally widespread. The Messages API has it on seven platforms, while Managed Agents has it on three. Platform choice therefore determines whether Managed Agents tracing is supported. The status is "Available" on the Claude API, Claude Platform on AWS and Claude Models on Google Cloud (Anthropic managed). The other four supported platforms carry no Managed Agents entry.

*AWS candidates.* Amazon Bedrock, Amazon Bedrock (bedrock-runtime) and Claude Platform on AWS each support OpenTelemetry for the Messages API on all models. Claude Platform on AWS alone adds Managed Agents, so the two Bedrock offerings drop out.

*Google Cloud candidates.* Claude Models on Google Cloud comes as Anthropic managed or Google managed. Both support OpenTelemetry for the Messages API on all models, and only Anthropic managed adds Managed Agents. Google managed drops out.

*Also excluded.* Microsoft Foundry is the fourth platform whose entry covers the Messages API only.

*Decision.* The shortlist for agent workloads is Claude Platform on AWS, Claude Models on Google Cloud (Anthropic managed) and the Claude API. Existing Messages API services stay where they are, since every candidate platform supports tracing them.